**Three reasons for a 400 on the first attempt**

Wiring up a security panel for a language school, a developer sends a raw HTTP request to sign a teacher out of Claude and gets a 400. She had placed the teacher's email address in the URL.

The beta Claude Enterprise Admin API endpoint `POST /v1/organizations/users/{user_id}/sign_out` returns 400 in these setup cases:

- The `id` in the path doesn't start with `user_`. `GET /v1/organizations/users` filtered by `email`, with the `read:members` scope, returns the right ID.
- The request omits the `anthropic-beta` value, which the error message names. The header is `anthropic-beta: admin-user-sign-out-2026-10-08`.
- The error code is `organization_not_enrolled_in_beta`, which means that the endpoint isn't available to the organization.

The first two are plain 400 responses, fixed by correcting the request. In this case, the developer replaces the email address with an ID such as `user_01AbCdEfGhIjKlMnOpQrSt`. Targeting the primary owner returns a separate 400, `cannot_sign_out_primary_owner`.